Customers of a genomics lab's chat assistant see the conversation freeze whenever Claude asks for a sequence alignment, because the backend holds everything until the job is done. Async tools on the Claude Messages API suit this case, provided the chosen model is one that supports them. The lab writes a loop with four duties. It runs the slow tool in the background and replies at once with a running result, a `tool_result` block with `"status": "running"`. It answers wait calls, which are Claude's calls to the `wait` tool. It sends late results, the final `tool_result` blocks for calls that were still running earlier. It also ends every call that the loop itself stops. The loop has to call the Messages API directly, since the SDK's tool runner doesn't support async tools.